At a game studio on the Enterprise plan, engineering lead Yusuf files a ticket with IT whenever his Slack channel needs Claude pointed at another code repository or started on a different model.

Claude Tag's channel manager role fits him. On Enterprise, an Owner can name channel managers for a channel. A Claude Tag admin can do it too, provided their role also sets **Identity & Access** to **Can manage**.

Once named, Yusuf opens the channel's Configure page through the **Configure** link under a Claude reply in the channel and finds extra editable cards. The **General** tab holds the channel's default model. The **Tools and access** tab adds **GitHub repositories** and **Access bundles**, bundles being sets of connectors, domains, repositories, plugins, and instructions. These powers cover the channels assigned to him.